As part of its sequence logic, the email-sequence skill in Anthropic's Marketing plugin (knowledge-work-plugins repository) has Claude define exit conditions and re-entry rules. An exit condition removes a recipient who converts, meaning completes the desired action, and Claude is to define what "conversion" means for that particular sequence. Re-entry rules say whether someone can come back into the sequence and under what conditions, for example "if a user churns again 90 days later, re-enter the win-back sequence".